**Get RBAC Role on the Claude API: what parameters does it need? Can I pass the role's name?**

The endpoint has exactly one path parameter, `rbac_role_id`. It is a string that holds the ID of the RBAC Role you want, and it fills the placeholder in `GET /v1/organizations/rbac_roles/{rbac_role_id}`.

The lookup is by ID, so a display name such as "Project Editor" is not what belongs in that slot. With the ID `rbac_role_016J8xVtKpDq3Wy9ZmN2hR4s`, the request line becomes:

```
GET /v1/organizations/rbac_roles/rbac_role_016J8xVtKpDq3Wy9ZmN2hR4s
```

Get RBAC Role is a beta endpoint in the RBAC Roles API, which only Claude Enterprise organizations can use.